# Timeline: How a Correction Enters the Small Business Plugin's Voice Profile

The shared file `small-business/shared/voice-profile.md` in Anthropic's Small Business plugin illustrates its upkeep rules with a sample owner, Ray Okonkwo. The dates below belong to that illustration.

**2026-07-27: the profile is built.** It follows the file's template, which opens with the heading "Voice profile — <owner name>" and two dated lines: Built, listing date and sources, and Updated, listing date and what changed. Ray's Built line cites 22 sent emails and his website, and his Updated line reads "initial." Below come fields for Greeting, Sign-off, Sentences, Contractions, Exclamations (never, rare or frequent), Ask timing, Calls it and Formality, then his verbatim characteristic phrases, a "Never uses" list and one real short email quoted exactly.

**When the owner changes a draft.** The file treats every owner edit as a signal. Claude is told to ask what the change was about and to record the answer, so that a correction made once never has to be made a second time.

**2026-08-14: the change is logged.** The note is appended to Updated instead of overwriting what was there, which keeps the reasoning visible:

```
Updated: 2026-08-14 — cut "Just following up" from follow-ups. Ray: "sounds
         like I'm nagging." Replaced with a specific reason each time.
```

**Every draft afterward.** The file is shared precisely so that one fix reaches all the skills that read it. Once an owner has struck "just following up," the plugin's intent is that no skill, whether it drafts invoice reminders or prospect follow-ups, uses the phrase again.